The external-response gate in the internal-investigation skill of Anthropic's employment-legal plugin (claude-for-legal repository) asks non-lawyers whether an attorney has reviewed a reply to a charge, demand or complaint. Internal memos, HR summaries and leadership briefings do not trip it when they are used only within the organization. The skill's privilege caveat still applies to those internal documents: marking a document does not itself create privilege.